Whether earlier web searches reduce what Claude has left depends on how a turn was continued in the Claude Messages API. After `pause_turn`, or when the last message holds nothing but `tool_result` blocks, prior searches in the turn remain on the tally unless they ran from code execution through dynamic filtering. With a resumption token from Resumable Messages (beta), the limit is applied request by request, so one turn can make more calls than the limit names. The limit in all these cases is the web search tool's `max_uses`.